`SELF_HOSTED_AGENT_PROXY_HEALTH_ADDR` sets the address of the health listener of Claude Code's self-hosted Agent Proxy. In a Kubernetes pod, set this environment variable to `:8081` whenever probes or monitoring need to call that listener. They can't reach `127.0.0.1` in the pod, so the loopback address doesn't work for them. The example Deployment sets it in the container's `env` list:

```yaml
env:
  - name: SELF_HOSTED_AGENT_PROXY_HEALTH_ADDR
    value: ":8081"
```